**We already collect OpenTelemetry from Cowork and Claude Code. Is the Compliance API redundant?**

The two overlap, but they answer different needs. OpenTelemetry (OTEL) logging streams per-event telemetry to infrastructure that you run, as the activity occurs. The Compliance API's session endpoints work after the fact: you retrieve retained per-session transcripts of Claude Enterprise sessions from Anthropic.

It's true that OTEL can also capture prompts and responses. Even so, Anthropic recommends the Compliance API for retrieving the content of Cowork and Claude Code sessions. A reasonable split is OTEL when you want a live event stream in your own systems and the Compliance API when you want to read what a session contained.